**If `bash` prints an enormous log, is that handled like an oversized MCP result, or are built-in tools exempt?**

They are handled the same way. Claude Managed Agents applies one rule to built-in agent tools such as `bash` and to tools from MCP (Model Context Protocol) servers: when a tool returns more than 100,000 characters, the output is automatically written to a file in the sandbox. You don't configure anything for this.

The threshold counts characters, not tokens, and 100,000 characters works out to roughly 25,000 tokens. For a log above that size, the agent receives a truncated preview and the path of the file that holds the full output.